The root cause is fixed, but a dozen stalled coding sessions are still sitting there, and the engineering manager of a small robotics company is about to tell everyone to recreate their work from scratch.

The failed sessions can be started again instead. They belong to a Claude Code self-hosted environment (public beta on Team and Enterprise plans), which runs cloud sessions on runners in the company's network. These runners use the Anthropic git proxy (`--use-anthropic-git-proxy`), where Anthropic serves git for each session, and the sessions had failed to start because of a git proxy problem.

Recovery after fixing the cause has two parts, in order:

1. Restart the runners that failed the sessions.
2. Have each session's creator send a message in their session, or have an Owner select **Retry**.